Direct API retrieval, fetching data from the Compliance API on demand, is the recommended choice for an integration unless data must outlive its retention period or its deletion. The exceptions call for export-and-archive: a legal-hold or audit horizon beyond 6 years, a content-retention policy shorter than the eDiscovery horizon, a finite custom conversation retention period, content to keep after deletion, Claude Tag session transcripts that must be retained, and a workflow that might hard-delete. Outside those cases, avoid maintaining a parallel copy.